# Predict the result: four ways to call a list method

Each snippet calls `client.messages.batches.list(limit=20)` in the Anthropic Python SDK, which lists Message Batches. Claude API list methods split their results into pages. Assume the account has more batches than fit on one page, and predict what each snippet sees.

**A** (client is `Anthropic`)

```python
all_batches = []
for batch in client.messages.batches.list(limit=20):
    all_batches.append(batch)
```

**B** (client is `AsyncAnthropic`)

```python
async def main() -> None:
    async for batch in client.messages.batches.list(limit=20):
        print(batch.id)


asyncio.run(main())
```

**C** (client is `AsyncAnthropic`, inside an async function)

```python
first_page = await client.messages.batches.list(limit=20)
for batch in first_page.data:
    print(batch.id)
```

**D** (continuing from C)

```python
print(first_page.last_id)
print(first_page.has_next_page())
```

## Answers

**A** collects every batch. Looping over the call triggers auto-pagination: the SDK fetches more pages on its own as the loop proceeds, so `limit=20` does not stop the loop at the first page.

**B** also visits every batch. It is the async form of auto-pagination, with `async for` inside `async def main()` and `asyncio.run(main())` as the entry point.

**C** prints only the IDs on the first page. The `await` returns one page object, and `.data` contains just that page's items.

**D** prints the cursor for the next page, then reports that another page exists.

Snippets C and D suit code that needs more granular control than the automatic loop gives. The page object has two more methods for that purpose: `.next_page_info()` returns the details used to fetch the following page, and `.get_next_page()` retrieves it.